Someone who needs to know what changed since a given time, wants a project update, or simply has to catch up on team activity can get a summary that picks out decisions, blockers and requests. The summary can be scoped to an Ando channel, a project, or a bounded time window. In the Ando plugin on the Claude marketplace, the skill that produces it is ando-catch-up.